An organization that wants its Claude usage and cost data programmatically has two different routes. One is reachable from the SDKs through `.analytics.usage` and `.analytics.cost` on `client.beta.organization`, and it is the Usage and Cost Analytics API. The other has no SDK methods and needs raw HTTP, for example curl, against `GET /v1/organizations/usage_report/messages` or `GET /v1/organizations/cost_report`. That second route is the Admin API's legacy usage and cost reports, which remain supported.